A logistics company on the Claude Enterprise plan wants to decide, team by team, who can ask Claude for help in Slack. Tomás, an Owner, has been posting reminders asking seasonal warehouse staff not to use it.

Role restriction for Claude Tag, the Claude app in Slack, replaces those reminders. It takes three console pages:

1. On the **Slack** page (`claude.ai/admin-settings/claude-tag/channels/slack`), open the **Advanced** tab and turn on **Restrict to roles with Claude Tag access** under **Access**. Only an Owner can change this toggle.
2. At `claude.ai/admin-settings/groups`, create groups and add the relevant members.
3. At `claude.ai/admin-settings/roles`, create a custom role with the **Claude Tag in Slack** capability turned on or off, and choose in the role editor which groups hold it.

Tomás gives the seasonal group a custom role with the capability off. Built-in roles always grant access, so only members on such a custom role are blocked.